**Verifying that a hook answered an MCP server's form**

Two signs show that an Elicitation hook in Claude Code accepted an MCP server's request for input on the user's behalf. The dialog stays away, and a debug log line includes both `Elicitation resolved by hook:` and `accept`. Producing them requires a task that leads the server to ask its question, given to Claude in a session launched with the debug flag:

```bash
claude --debug
```